**Glossary for the Agent Sandbox API change in self-hosted Claude Managed Agents**

Operators who move self-hosted Claude Managed Agents sandboxes from `v1alpha1` to `v1beta1` on Google Kubernetes Engine (GKE) meet these terms.

**Served version.** An API version that the cluster answers. From 1.36.3-gke.1767000 until 1.37.2-gke.1325000, GKE serves both `v1alpha1` and `v1beta1`. The move therefore opens by upgrading any cluster earlier than 1.36.3-gke.1767000 to that version or a later 1.36 version. Clusters already there skip the upgrade.

**Rollback floor.** Rolling back to release 0.16.0 or earlier needs GKE 1.35. GKE can't return to 1.35, so upgrading the cluster gives up that rollback for good.

**Stored versions.** The `storedVersions` list in the status of a custom resource definition (CRD). Once every object is stored as `v1beta1`, you set the list once per cluster:

```bash
kubectl patch crd sandboxes.agents.x-k8s.io --subresource=status \
  --type=merge -p '{"status":{"storedVersions":["v1beta1"]}}'
```

Three more commands of the same shape cover `sandboxclaims.extensions.agents.x-k8s.io`, `sandboxtemplates.extensions.agents.x-k8s.io` and `sandboxwarmpools.extensions.agents.x-k8s.io`. Later GKE versions refuse new sandboxes if you skip them.

**Missed object.** An Agent Sandbox object that was not re-stored before `storedVersions` was patched. Kubernetes doesn't verify that the re-store finished, and after `v1alpha1` is gone you can neither read nor delete such an object.

**Owner reference.** An entry in `metadata.ownerReferences` on a persistent volume claim, Secret, pod or Service. In each environment's namespace, objects whose first owner reference has the `apiVersion` `agents.x-k8s.io/v1alpha1` get a JSON patch that replaces `/metadata/ownerReferences/0/apiVersion` with `agents.x-k8s.io/v1beta1`. The update keeps deleted sandboxes from leaving volumes and Secrets behind. Where an admission policy refuses the Secret edits, Secrets are left out, and you delete the Secrets whose names start with `<sandbox-name>-nonce` whenever a sandbox from before the move is deleted.